**Annotated design: a PHP sign-up flow for Claude Models on Google Cloud (Google managed)**

A PHP invoicing tool wants each Claude request attributed to the end customer behind it, which it does by sending the ID of that customer's user profile. The design has one setup stage and two runtime stages.

**Setup, done before launch.** The team picks the organization that creates the profiles. For the Google managed offering, that is an organization on the Claude API, with an organization on Claude Platform on AWS as the alternative. Profiles on Claude Platform on AWS don't always report restrictions or bans, so the team takes the Claude API. The tool sends IDs from two Google Cloud projects, so both are linked to that organization, and the team then tells its Anthropic account team which projects it linked. A platform that offers zero data retention (ZDR) has an extra step ahead of this one: it looks at how to keep ZDR off a Google Cloud project before linking a project for end customers who aren't eligible.

**Stage one, registration.** The sign-up handler creates the profile and stores its ID with the customer record. The first draft created it lazily inside the chat handler, just ahead of the first call. That was changed because a new profile can need a minute or more to reach the Google managed platform.

**Stage two, each request.** The chat handler uses the latest version of the SDK client for this platform, created in PHP with `Anthropic\Vertex\Client`. Python code would use `AnthropicVertex`. The handler passes the stored ID in the client's user profile argument, and the client sends it as the `anthropic-user-profile-id` header. The request body is the wrong place for the ID on this platform.